# Side by side: standard and pushed authorization requests for signing in with Claude

An authorization request is the step in which an app asks `auth.claude.com` to sign a person in. During the beta of signing in with Claude, there are two supported ways to deliver its parameters.

| | Standard request | Pushed authorization request (PAR) |
| --- | --- | --- |
| Where the parameters go | Query string | Request body |
| Endpoint that receives them | `https://auth.claude.com/oauth/authorize` | `https://auth.claude.com/v1/oauth/par` |
| Role of `request_uri` | Not sent | Returned by the PAR endpoint, then placed in the authorization URL |
| Open to public clients | Yes | Yes |

The last row matters for apps that have no client assertion to send. Such an app, called a public client, provides only `client_id` from the set of client authentication parameters, and neither request style is closed to it.

Both styles drop the same three parameters. Sign-in makes no use of `connection_type`, `connection_auth_target`, or `user_profile_id`, so they stay out of the query string and out of the PAR body.

There is a third arrangement that might look similar but isn't available: hosting the authorization request at your own URL and having the server retrieve it. `auth.claude.com` doesn't fetch such a URL. The discovery document, which describes what sign-in supports, records this by setting `request_uri_parameter_supported` to `false`. Developers who see that value can wrongly conclude that PAR is turned off. The flag concerns only URLs that you host. A `request_uri` issued by the PAR endpoint works, and following a pushed request is the only time the parameter belongs in a sign-in request.